"Which region?" "What instance size?" "Enable autoscaling?" Asking these one at a time turns a deployment setup, with its dozens of choices that depend on each other, into a long exchange of messages. A single form in the conversation can show every option together, supply defaults and validate the entries. A Model Context Protocol (MCP) server provides such a form as an MCP App, which is an interactive HTML interface that a supporting host renders in the chat.